**What's the mechanical reason a bug hunt improves with Claude's thinking turned on?**

It comes from how the text is generated. Claude models, `claude-opus-5-6` included, write a response one token at a time, where a token is a word or a piece of a word. With no thinking, the very first tokens are already the answer, so Claude has no space to try out a hypothesis or notice an error before committing to it. Thinking supplies that space ahead of the answer. A bug hunt involves several steps, which is why it benefits. Debugging, analysis and agent work are the kinds of multi-step tasks that gain the most from thinking on Claude Platform.